Test boards are wired by cable to a bench computer at a company that makes smart thermostats. The firmware team wants an agent to flash builds and read the results, so its commands have to execute on that computer. The team still doesn't want to write the agent loop.

Claude Managed Agents offers a choice that fits. It is a hosted product in which Anthropic runs the agent loop and normally provisions a sandboxed container for each session, a session being one run of the agent. A developer who wants tools to execute on their own worker instead chooses an environment of type `self_hosted`.

The decision is made in the environment config, the configuration that covers the sandbox. The agent config, with its tools, skills, model and system prompt, is a separate piece. Under `self_hosted`, the bench computer acts as the team's worker, and the agent's tools execute there.